**Maximum content size in MB** limits how much content the Claude API puts in each span sent to an OpenTelemetry destination. The Claude Console fills it in according to the **Provider** you select, and you can change the number to fit what your observability platform accepts. An empty field means the API sends as much as it allows. The setting is optional and appears under **Advanced** in the **Traces** section when **Span content** is **Full content**.